Editing the Claude API key in `.env` can appear to do nothing for a self-hosted Claude Managed Agents Docker Compose stack. The reason is precedence: when the shell running Compose defines the same variable, the shell's value wins. So a corrected key takes effect only if that shell no longer sets `ANTHROPIC_API_KEY`, which is why `unset ANTHROPIC_API_KEY` comes before the Compose command:

```bash
unset ANTHROPIC_API_KEY
docker compose up -d
```